An online furniture store runs its shopping assistant through Claude Models on Google Cloud (Anthropic managed). A developer there tries to fetch the text of a flagged customer message and receives 403. A friend who works on Claude Platform suggests checking a token scope, and the developer wonders whether that advice carries over.

The fix depends on the platform. On Claude Models on Google Cloud (Anthropic managed), and likewise on Claude Platform on AWS, a 403 on a Safety Cases API message read (a request to read a flagged message) is handled by checking your setup against each step for getting access to the Safety Cases API. The friend's tip about the `flagged_messages:read` scope belongs to the Claude Platform fix. The furniture developer should go through the access steps in order and compare each with what is configured.